A mobile developer answered every automated comment on his pull request, explaining why each one was handled. After his next push, the follow-up review still lists those items as outstanding, and he cannot see why.

The Claude Code 2.1.268 changelog describes a Code Review addition that answers him. Follow-up reviews gained a note under the still-open findings list. It explains that resolving a finding's thread, not just replying to it, stops later reviews from counting it as open.

His replies alone left the findings counted as open. For each finding he considers settled, he resolves its thread, and later reviews stop including it among the open ones. Findings he only replies to remain in the still-open count.